Once in a while, the permissions cache at a ferry operator shows a team with no access at all, and the next refresh restores it. The sync code stores whatever comes back from the company's Claude Enterprise (claude.ai) organization and converts missing values to an empty list.

That conversion hides a distinction the Admin API makes. A group's `role_ids` field lists the IDs of the custom roles attached to it. An empty array, `[]`, means the group has no roles. A `null` means role data was temporarily unavailable, so the read was degraded and should be retried.

The sync should keep its cached value on `null`, call `GET /v1/organizations/rbac_groups/{rbac_group_id}` again, and store an empty list only on `[]`. To turn IDs into names and permissions, it uses `GET /v1/organizations/rbac_roles/{rbac_role_id}` and `GET /v1/organizations/rbac_roles/{rbac_role_id}/permissions`.